**Q: Surely Claude's web fetch tool is useless unless somebody pastes a link? Nobody on my team ever does; they just name the document they mean.**

It can still work if you enable the web search tool in the same Messages API request. With both tools on, a user can name a specific page or document and leave out the URL, as in "read the README from the anthropics/anthropic-sdk-python repository." Claude (`claude-opus-5-6`, for example) uses web search to locate that page and then retrieves the result with web fetch.

Search matters here because web fetch only accepts URLs that have already appeared in the conversation, and earlier web search results are one of the allowed sources. A URL that appears only in Claude's own output can't be fetched.